Whatever language you use, the Anthropic SDK hands back the HTTP status and the response body's error details when a Workload Identity Federation exchange fails. The request ID comes too, except in C# and PHP; look for it on the error, in the exception's response headers, or in the message. The type to handle is `UnexpectedStatusCodeException` in Java, `error` in Go, `Anthropic::Credentials::WorkloadIdentityError` in Ruby, `WorkloadIdentityException` in C#, `OAuthException` in PHP, and `WorkloadIdentityError` elsewhere.